**Keeping silent, long commands from being aborted**

A long command that produces no output risks being aborted by an idle timeout, and a client needs a signal to show that the work is still running. Claude Code 2.1.271 addressed both points with a progress update sent at 30-second intervals for as long as a tool call runs. The improvement was made to the command `claude mcp serve`.